A blanket find-and-replace is risky when carrying custom mounts or Compose files through a Docker Compose upgrade of self-hosted Claude Managed Agents from 0.15.0 or earlier. Renaming the host path, which precedes the first colon of a `volumes:` line, makes Docker mount an empty directory. Only the container side changes. Skip that side, though, and the server fails to find your files. Across the new `.env`, `compose.config.yaml`, and Compose files, `/run/cma-onprem/` turns into `/run/cma-server/` and `/etc/cma-onprem/` turns into `/etc/cma-server/`.